A ticket titled "history gets changed somewhere" has sat untouched on the board of an event-ticketing support agent. It gives nobody enough to act on. The agent runs on Claude Haiku 5.5, where preserved thinking applies: the Claude API checks replayed `thinking` blocks against the conversation that produced them, and a rewrite of earlier content invalidates later blocks.

Split the ticket into one record per edit, covering every request-diff verdict and every confirmed lead. Each record holds four things:

1. The cause in the API's words, called the `pattern`.
2. The site in the code that makes the edit.
3. The traffic class on which it occurs.
4. Whether it is deliberate or accidental.

The last item selects the fix. Accidental edits are removed outright, while deliberate ones get an append-only form or, where none exists yet, are measured and decided.